**Reviewing a Python handler that runs a Claude Managed Agents agent per request. What should be in it, and what shouldn't?**

For a conversational or Outcome agent, expect this order:

1. Load the agent and environment IDs from config or env.
2. Create the session:
   ```python
   sessions.create(agent=AGENT_ID, environment_id=ENV_ID,
                   async_tools={"type": "enabled"},
                   resources=[...], vault_ids=[...])
   ```
3. Print `https://platform.claude.com/workspaces/default/agents/sessions/{session.id}` for live viewing, with your workspace slug in place of `default`.
4. Smoke-test if the job depends on MCP servers, credentials or locked-down hosts.
5. Open the stream, send the kickoff, then loop.

Reject an unguarded `agents.create()` next to `sessions.create()`. It makes a new agent on every run, which is the #1 anti-pattern. A single script that must do both wraps creation in `if not os.getenv("AGENT_ID"):`.